**Telling Claude what an athlete's meal plan must contain**

An athlete's one-day meal plan from Claude can be required to carry calories, macronutrients, meal times and gram portions. After the line "Generate a one-day meal plan for an athlete that meets their dietary restrictions." and inputs such as `- Height: {prompt_inputs["height"]}` (likewise `weight`, `goal` and `restrictions`), the prompt ends with this block:

```
Guidelines:
1. Include accurate daily calorie amount
2. Show protein, fat, and carb amounts
3. Specify when to eat each meal
4. Use only foods that fit restrictions
5. List all portion sizes in grams
6. Keep budget-friendly if mentioned
```

The Claude with Amazon Bedrock course on Claude Academy uses it to demonstrate quality guidelines.